Over the years a restaurant franchise has written 620 separate kitchen and front-of-house procedures. A developer has packaged each as a skill and plans to hand the whole set to one staff-training assistant on Claude Managed Agents.

The plan exceeds a limit. An agent, the persisted configuration that every session starts from, lists its skill references in the `skills` array, and that array holds at most 500 entries. A list of 620 is 120 too long.

Two routes fit within the cap. The developer can merge or drop procedures until 500 or fewer remain, or create two agents through `POST /v1/agents`, one for the kitchen and one for front of house, each with its own `skills` array. The application then starts each session from the matching agent ID. The field is optional, so an agent with no skills simply omits it.